# Pairing session: two failing requests, two different repairs

Two engineers are debugging a rendering assistant built on async tools in the Claude Messages API. Each render call gets a running result at first and, once the job ends, a late result: another `tool_result` block for that same call. Two logged requests came back with `` `tool_result` blocks must come before other content ``.

**Noor:** One error, two requests. Can I apply one patch to both?

**Felix:** First find where the extra content is, because that decides the fix. What does the first request look like?

**Noor:** A single `user` message. It has a text block saying "render finished", then the late `tool_result`.

**Felix:** So the content shares a message with the result. Move the `tool_result` blocks to the front and let the text follow them. That reorder resolves it.

**Noor:** The second request has no text at all, only a thumbnail.

**Felix:** An image counts as other content just like text. Either one ahead of a late result causes this error. Is the thumbnail in the result's message?

**Noor:** No, it has its own `user` message, immediately before the one with the late result.

**Felix:** That's the other branch. The API merges those two messages, so the thumbnail still precedes the result. For standalone content in that spot, you move it after the results or you drop it.

**Noor:** We attach that thumbnail automatically, and nothing in the conversation depends on it.

**Felix:** Then delete the message, which is a valid fix. If a user had supplied the picture and wanted it seen, we'd place it after the results instead.